During a cleanup of old automation, an operations manager at a small startup wants to know how old one of the company's non-human Anthropic identities is, when it last changed, and whether it has already been retired. The `anthropic_service_account` data source in the Anthropic Terraform provider answers all three questions for a service account, the provider's term for a named non-human identity within the caller's organization. `created_at` records when the service account was created, and `updated_at` records when it was last updated. The third attribute, `archived_at`, works as a status check: if it is set, the service account is archived. All three are read-only Strings. The manager gives the data source the account's ID through `service_account_id` and then checks whether `archived_at` has a value.